The Promptfoo evaluation for the Text-to-SQL with Claude cookbook, in Anthropic's claude-cookbooks repository, is run in three steps. First, set the `ANTHROPIC_API_KEY` environment variable, or any other keys required by the selected providers. Next, `cd` into the `evaluation` directory. Then run the eval command, which uses `promptfooconfig.yaml` and sends its output to `../data/results.csv`.

```
export ANTHROPIC_API_KEY=YOUR_API_KEY
cd evaluation
npx promptfoo@latest eval -c promptfooconfig.yaml --output ../data/results.csv
```